**Per-message effort: when a level starts and how long it lasts**

Per-message effort, a Claude API beta that sets effort through a `system` message, applies its new level beginning at a `user` turn that contains new input. From there the level persists until a later message changes it. A turn made up solely of `tool_result` blocks is not treated as new input, so such a turn does not start the new level.